A warehouse team leader builds the rota every week and also deals with pickers who want to trade days. He asks whether Claude can only show him the schedule or can also take part in building it and in handling those trades.

With the Planday integration for Claude, which is in early access, five of the 12 tools concern shifts:

```
list_shifts
create_draft_shift
assign_shift
publish_draft_shifts
approve_shift_swap
```

The first four names match the integration's Scheduling capability, which is to view, create, assign and publish shifts by department, employee or date. Those names are `list_shifts`, `create_draft_shift`, `assign_shift` and `publish_draft_shifts`. The fifth, `approve_shift_swap`, is the one that concerns swaps between staff. The team leader makes his requests in natural conversation, and according to the listing each action respects his existing Planday permissions.